**I'm writing a type for the response of the Claude API call that redacts a memory version. What fields should I expect?**

The beta endpoint `POST /v1/memory_stores/{memory_store_id}/memory_versions/{memory_version_id}/redact` returns a `BetaManagedAgentsMemoryVersion` object. Its example 200 response has thirteen fields:

- Identifiers: `id`, `memory_id`, `memory_store_id`
- Kind of record: `type` (`"memory_version"`) and `operation` (example value `"created"`)
- Content: `content`, `content_sha256`, `content_size_bytes`, `path`
- Creation: `created_at`, `created_by`
- Redaction: `redacted_at`, `redacted_by`

The example fills the content fields with placeholder values. Make those four nullable in your type, because a redacted version is retrieved with `content`, `path`, `content_size_bytes` and `content_sha256` set to `null`.